**Finance asked me to forecast spend after we leave Claude Opus 4.1 for Claude Opus 5.6. Do I multiply last month's token counts by the new price?**

That would use counts that may be too low. Claude Opus 5.6 costs less per token than Claude Opus 4.1, but the same text can take more tokens. Allow for higher token counts in your estimates and in any limits your code sets. The same advice applies to teams migrating Messages API code from Claude Opus 4.6 or Claude Opus 4.5.

Requests that include images need extra attention from those three starting models. Recheck what the images cost on Claude Opus 5.6, and recheck the coordinates that your code works with.